**On our Claude Code self-hosted runner, commits made in lifecycle hooks come out unsigned and the LFS pre-push hook doesn't fire. What changed?**

Claude Code 2.1.283 changed how git behaves inside the self-hosted runner's lifecycle hooks, in three ways. It skips a repository's Git LFS `pre-push` hook, it ignores a system `core.hooksPath` that is writable, and it does not sign commits unless `--configure-git` is used. Both of your symptoms match that list. The release also changed the handling of `GIT_SSL_CAINFO` and `GIT_SSL_NO_VERIFY` under Anthropic-managed git: the runner's own git always verifies Anthropic's git route, and warning lines state what applies where.